# Teaching skills in Claude for Teachers

Teaching skills are one of the Claude capabilities that Anthropic includes in Claude for Teachers, its free offering for U.S. K-12 education. When a school or district has been set up, its educators and school staff get the skills free, together with state standards, the high-quality curricula beneath those standards, and connections to K-12 tools that teachers already use.

The set of skills grew on August 28, 2026, when Anthropic announced two additions for back-to-school. Learning Commons co-developed both. The first, Lesson preparation, looks ahead to an upcoming lesson: Claude helps the teacher plan for its key moments, with the stated aim that the teacher is prepared and confident. The second, Check for understanding, concerns student thinking. It builds short, standards-aligned checks that bring out what students are thinking, so that the teacher knows what to teach next. At launch it was available for math.

Existing skills changed in the same release. Student-facing materials received accessibility upgrades, and the lesson planning skill gained a lesson preparation step. Lesson preparation thus appears in two places, as a skill of its own and as a step inside lesson planning.

Teaching skills also reach people outside the product. Through its Beneficial Deployments mission, Anthropic publishes teaching skills as public goods for the community of developers building for teachers. The company places this work within its broader efforts in education, which it describes as focused on supporting teachers and improving learning outcomes for students.